# Questions from teams running Claude Managed Agents sessions

**Our session was created without an error. Does that prove the MCP credentials are good?**
It does not. A vault (the store of credentials that Anthropic manages on your behalf) can hold a credential that is invalid for a declared MCP (Model Context Protocol) server, and session creation succeeds anyway. The failure is reported afterward, as a `session.error` event that describes the MCP auth problem.

**Is that MCP server lost for the rest of the session?**
Authentication gets another attempt. The retry happens the next time the session moves from `session.status_idle` to `session.status_running`.

**Can we fetch the stored token through the API to see what went wrong?**
No. The secret fields you send to a vault are write-only: `token`, `access_token`, `refresh_token`, `client_secret` and `secret_value` never come back in an API response. Debugging has to rely on the `session.error` event and on your own record of what you supplied.

**A tool returned a huge result, and the agent saw only the beginning. Was the rest dropped?**
The rest was saved. Any tool output longer than 100,000 characters, which is roughly 25,000 tokens, is moved to a file in the session's sandbox. The agent gets a truncated preview together with the path of that file, and it can open the full content with the built-in `read` tool.

**Which setting turns that offloading on?**
There is nothing to set. Offloading is automatic and needs no configuration.